`ANTHROPIC_FOUNDRY_API_KEY`, `ANTHROPIC_FOUNDRY_AUTH_TOKEN` and the `--foundry-resource` flag each make the Anthropic CLI (`ant`) select Microsoft Foundry, starting with version 2.6.0. A similarly named variable behaves differently: `ANTHROPIC_FOUNDRY_RESOURCE` set by itself does not cause the selection. Since `ant` uses the first credential that matches, Foundry is chosen only if no earlier source, such as `ANTHROPIC_API_KEY`, has matched.